The stop reason `schema_enforcement_failed` is new with Claude Sonnet 5.6; Claude Sonnet 5.5 doesn't return it. It can accompany a response that fails to match the developer's schema, which happens rarely, and it applies to both structured outputs and strict tool use. Amazon Bedrock handles the case differently and returns an error in its place. Applications should look at the stop reason and deal with a failure first, and only afterward parse the JSON or run the strict tool call.